# Quick reference: limits on memory, vaults and multi-agent sessions

The figures below apply to Claude Managed Agents, as recorded in the feature inventory of Anthropic's launch-your-agent repository (refreshed 2026-09-21).

| Feature | Item | Limit |
|---|---|---|
| Memory stores | Size of one memory | 100 kB (about 25k tokens) |
| Memory stores | Memories per store | 10,000 |
| Memory stores | Stores per session | 8 |
| Memory stores | `instructions` on an attachment | 4096 characters |
| Vaults | Credentials per vault | 20 |
| Multi-agent | Delegation depth | 1 |
| Multi-agent | Unique agents in a roster | 20 |
| Multi-agent | Concurrent threads | 25 |

**Memory stores** are text collections that persist across sessions. The inventory recommends many small focused files and multiple scoped stores, such as per-user stores plus a shared read-only reference. A store is attached only at session creation, as `{type:"memory_store", memory_store_id, access, instructions}` in `resources[]`, where `access` is `read_write` by default or `read_only`.

**Vaults** hold third-party credentials. Keys must be unique inside a vault and cannot be edited, so a change requires archiving and recreating the credential. At runtime the first matching vault is used, and an MCP server with no matching credential is reached over an unauthenticated connection.

**Multi-agent sessions** have a coordinator delegating to a roster of agents in separate threads. The coordinator may call multiple copies of one agent. Threads created for consulting an advisor model do not count toward the 25, and archiving an idle thread frees a slot under that cap.